**Specification: an admin console for agent memory**

This specification maps console features onto the API for Claude Managed Agents memory stores, the persistent text-file collections that agents use across sessions. They are in public beta; requests carry `agent-memory-2026-07-22` and must not also carry `managed-agents-2026-04-01`, which would return a 400.

**Routes.** The backend talks to paths under `/v1/memory_stores`. "New store" uses `POST /v1/memory_stores`, the file browser uses `GET /v1/memory_stores/{memory_store_id}/memories`, and a single file is addressed at `POST /v1/memory_stores/{memory_store_id}/memories/{memory_id}`. "Archive" uses `POST /v1/memory_stores/{memory_store_id}/archive` and needs a confirmation dialog because there is no unarchive. Operators who prefer a terminal can run `ant beta:memory-stores ...`.

**History tab.** It shows memory versions, the immutable snapshots made at each change, from `GET /v1/memory_stores/{memory_store_id}/memory_versions`. Each control matches a filter:

| Control | Filter |
| --- | --- |
| File | `memory_id` |
| Kind of change | `operation` |
| Session | `session_id` |
| API key | `api_key_id` |
| Date range | `created_at_gte`, `created_at_lte` |

**Author column.** The value comes from `created_by`, an actor object, and the console needs a label for each `type`: `session_actor`, `api_actor` and `user_actor`.

**Redacted rows.** A redacted version has lost `content`, `content_sha256`, `content_size_bytes` and `path`, so those cells must tolerate missing values. Everything else remains, including actor and timestamps, and the row should display `redacted_at` and `redacted_by`.

**Delete button.** An operator should remove the text they actually viewed, so the delete is conditional. In the Python SDK, pass the hash that was loaded with the page:

```python
client.beta.memory_stores.memories.delete(
    mem.id,
    memory_store_id=store.id,
    expected_content_sha256=mem.content_sha256,
)
```